Two partners at a landscaping firm share a team design subscription and expected finished, on-brand flyers to appear with no effort from them. They ask how much of the job is still theirs.

In the canva-creator skill of Anthropic's small-business plugin, asset generation for Canva Pro and Teams users is semi-manual. Autofill, which fills a brand template's variable fields to create a design, is an Enterprise-only feature according to the skill's Canva API reference, and Pro and Teams have no direct "copy template" endpoint.

The work is therefore divided. Claude creates the design shell and populates what the API allows. One of the partners then opens Canva, applies the brand-specific edits, and returns the design ID so that the design can be exported.